**Q: I'm new to Claude Code. Is there some setting that could be stopping it from reading my AGENTS.md? I have no idea where to look.**

Yes, the setting is called **Project instructions**. Start Claude Code in a terminal session and type `/config`, which brings up the settings panel. Find **Project instructions** and look at its value: you want to be sure it is neither `claude-md` nor `managed-only`.

There is one more possible outcome. The panel may have no **Project instructions** entry at all. That absence tells you something specific: you are in a session that can't load `AGENTS.md`.